Players in a text adventure game sit waiting while the story's next passage appears, and the solo developer who built it wonders whether he can pay more to make the words arrive sooner.

Anthropic offers fast mode for that trade. Fast mode is a research preview that generates output much faster, and it does so at premium pricing, so the gain in speed comes with a higher cost. As of Anthropic's May 12, 2026 changelog entry, fast mode ran on Claude Opus 4.7 as well as Claude Opus 4.6, was marked Beta, was listed for API accounts, and was available by waitlist. For the developer, the decision turns on whether much faster output is worth the premium price, and using it depends on getting access through the waitlist.